An IT director has several agent platforms on a shortlist and no clear checklist for comparing them. One published checklist comes from Brandon Fuller, CTO of ABC Legal, a U.S.-based legal document delivery company. Anthropic's August 17, 2026 customer story reports that Fuller evaluated multiple frameworks before settling on Claude Managed Agents as the organization's agentic harness.

His criteria were specific. The platform had to provide versioning, observable sessions, workspace billing, model selection, memory primitives and MCP wiring for connecting agents to tools. The requirement he ranked as most critical was that there be no infrastructure to babysit. Claude Managed Agents suited that last point because Anthropic's managed infrastructure owns what makes an agent run, which matched how Fuller wanted to operate. The director can use these seven items as comparison columns, keeping in mind that they reflect one company's priorities.